A cost estimate for a cached workload needs five rates, and one Claude model lists them as follows in USD per million tokens:

| Rate | Applies to |
| --- | --- |
| $0.20 | Prompt cache read |
| $8 | Input |
| $10 | 5-minute cache write |
| $16 | 1-hour cache write |
| $40 | Output |

Choosing the longer cache duration therefore adds $6 per million tokens written. These are the list prices of Claude Fable 5.2.